**Fallback classifier model in Claude Code auto mode**

The fallback model is what Claude Code runs the auto mode classifier on when its usual choice can't be used. It applies when Claude Sonnet 5, or the model in `ANTHROPIC_DEFAULT_SONNET_MODEL`, is unavailable from your provider or is excluded by a model policy. The fallback is your session's own model. In a Fable session, it is an Opus model instead. The classifier is the model that reviews actions in auto mode in place of permission prompts.